**Marketing at Charm Industrial: what do the Claude agents do?**

Charm Industrial, which sells carbon removal credits, runs marketing operations agents powered by Claude. These AI agents handle three kinds of work: they manage marketing backlogs, generate drafts of blog posts, and support outbound communications. Anthropic's case study on Charm Industrial says the agents automate tasks that previously required dedicated staff time, and it counts automated marketing operations among the company's main results with Claude.